A QA engineer at a logistics company has a demo coming up, and the video feature in her team's React Native app, built on Zoom Video SDK, is misbehaving. She wants a quick checklist first and deeper troubleshooting material if the checklist falls short.

The `zoom-video-sdk-react-native` skill, included in the partner-built Zoom plugin in the anthropics/knowledge-work-plugins repository, has both. Under Operations it lists `RUNBOOK.md`, described as a "5-minute preflight and debugging checklist." It also has three troubleshooting pages:

- Common Issues: `troubleshooting/common-issues.md`
- Version Drift: `troubleshooting/version-drift.md`
- Deprecated and Contradictions: `troubleshooting/deprecated-and-contradictions.md`

Since time is short, she can begin with the five-minute runbook, which serves both as a preflight check and as a debugging aid. If the fault remains, she can open whichever troubleshooting page fits her suspicion: a common issue, version drift, or a deprecated item or contradiction.